To detect the point where a conversation was compacted, a TypeScript Agent SDK application looks for a system message whose subtype is `"compact_boundary"`. Reading `compact_metadata.trigger` tells it whether the compaction was `"manual"` or `"auto"`, and the same object supplies a numeric `pre_tokens` value. The SDK calls this message type `SDKCompactBoundaryMessage`.

```typescript
import { query } from "@anthropic-ai/claude-agent-sdk";

for await (const message of query({ prompt: "Hello" })) {
  if (message.type === "system" && message.subtype === "compact_boundary") {
    console.log(message.compact_metadata.trigger, message.compact_metadata.pre_tokens);
  }
}
```